**Threads and the Context tab: where results live**

A thread is the session that carries out a task in a Claude Code project. Each new one shows up in the project conversation, and clicking it opens the thread. Its full results stay inside the thread, so open it to read them. Files that the thread produced can also be found in the project's **Context** tab. Projects are in public beta on Pro, Max, Ultra, Team, and Enterprise plans.